**Pages, characters or blocks: how Claude says where a passage is**

A travel planner sends Claude a plain text itinerary, a PDF brochure and a packing list built as custom content blocks. The locations that come back use three different units. Brochure passages arrive as pages, in `start_page_number` and `end_page_number`, under the type `page_location`. Itinerary passages arrive as character offsets, in `start_char_index` and `end_char_index`, under `char_location`. Packing list items arrive as block positions, in `start_block_index` and `end_block_index`, under `content_block_location`. Since a single Claude API response can mix them, the planner checks every citation's `type` before reading its range.